**Letting a late-starting hook finish during shutdown**

A `spawn-runner` hook that begins just before the orchestrator receives `SIGTERM` may need its whole timeout to complete. In Claude Code self-hosted environments, in public beta for Team and Enterprise plans, the margins that cover this case are 10 seconds and 15 seconds. The drain window must exceed the hook timeout by 10 seconds or more, and the supervisor's stop timeout must exceed the drain window by 15 seconds or more. Recalculate both after changing `--hook-timeout`. The drain window is the `--shutdown-drain-sec` flag, available from v2.1.299, and the startup log line with `shutdown drain:` reports the stop timeout to configure.